**If two Claude Code mods both put a button in the band with the same hotkey, which one wins? Mine stopped responding after I installed another mod.**

Neither wins. In the terminal, when another mod's row in the band (the area above the prompt) uses the same hotkey as yours, the key presses neither button. To identify the conflicting mod, turn off the other mods that draw rows one at a time, trying the key after each, until it works again. Then change your own button's `hotkey`, or ask the other mod's author to change theirs.